*While one script's call is rate limited, do the thread's other scripts keep working? I assumed that's the point of async.*

They don't. In Claude Managed Agents with async tools (beta, header `managed-agents-2026-04-01`), a rate limit on your organization's sessions holds up the whole thread. The server retries the script's call later, and the thread does nothing else until then.

Since the server performs the retry, you don't have to reissue the call yourself. Expect a period in which that thread makes no progress on any of its work, and keep in mind that the limit in question applies to your organization's sessions, not to the individual script.